**Declaring tool arguments in Python without writing JSON Schema**

You do not have to write JSON Schema by hand for a simple custom tool in the Python Claude Agent SDK. Give the `@tool` decorator a dict of argument names and Python types, and the SDK produces the JSON Schema. If Claude should also see an explanation of a field, the type goes inside `Annotated` together with that explanation.

```python
from typing import Annotated, Any
from claude_agent_sdk import tool

@tool(
    "echo_latitude",
    "Repeat a latitude back",
    {"latitude": Annotated[float, "Latitude coordinate"]},
)
async def echo_latitude(args: dict[str, Any]) -> dict[str, Any]:
    return {"content": [{"type": "text", "text": str(args["latitude"])}]}
```